The client-report skill in Anthropic's anthropics/financial-services repository covers what a portfolio holds in two steps. Its allocation overview presents current allocation with a pie chart or bar chart and a table of asset class, % of portfolio, $ value and benchmark %. Its holdings detail table lists each security with asset class, shares, price, value, % of portfolio and QTD (quarter-to-date) return.